Cache entries can start appearing after a model upgrade even though nobody edited the prompt or its `cache_control` markers. Consider a 900-token system prompt in a Claude API application. It was below the 1024-token requirement of Claude Opus 4.8 and so was silently not cached. After the move to Claude Opus 5 it exceeds the new 512-token requirement and is written to the cache. The cause is the halved minimum cacheable prefix of Claude Opus 5.